**Q: My failed plugin install in Claude Code printed a "Left on disk" list of folders. I figure I have to delete those by hand before retrying, right?**

No manual cleanup is needed. The `Left on disk` list can accompany a failed move during a Claude Code plugin install, and it names folders that were set aside inside the plugin cache, the directory under `~/.claude/plugins/cache` that holds a folder for each plugin version.

Those set-aside folders get removed in either of two ways: by a later install of that same plugin version, or by a plugin cache cleanup. Leave them where they are, fix whatever blocked the install (often another program using the plugin's folder), and run the install again.